**How a question about your code gets answered**

Suppose a task depends on knowing how some part of your project works. That understanding comes from two actions carried out at the time of need: searching through the codebase and reading files. In Claude Code, the searching is done with a search tool, and the files are read on command. This is how Claude Code gathers context about a codebase, with no index of the entire project behind it.